**Q: My understanding is that I can skip the REST call and just start RTMS from inside the Zoom client. Is that correct?**

That is correct. In the flow described by the RTMS (Real-Time Media Streams) bot guide of the partner-built Zoom plugin, found in Anthropic's anthropics/knowledge-work-plugins repository, the first step is triggering RTMS, and there are two ways to do it. One is the REST API call:

```
POST /meetings/{meetingId}/rtms
```

The other is starting RTMS manually from the Zoom client. The API trigger is therefore optional. Whichever way RTMS gets started, the bot's next step is the same: it waits for Zoom's `meeting.rtms_started` webhook before connecting.